**The `skills` array of the `init` message (Claude Agent SDK)**

The `skills` array is a field of the system message with subtype `init`, which the Claude Agent SDK yields near the start of the message stream. It shows which Agent Skills loaded, before Claude begins working. Two groups appear in it: the user-invocable skills you defined with a `description` or `when_to_use` frontmatter field, and the bundled skills that ship with Claude Code. The `skills` option on `query()` has no effect on this array, so a skill is listed whether or not that option names it.